**Preparing GKE for Claude Managed Agents sandboxes**

On GKE, the gVisor pods of self-hosted Claude Managed Agents sandboxes need a node pool created with `--sandbox type=gvisor`, known as a GKE Sandbox node pool. Autopilot users skip creating it, since the pool is provisioned for them. The API version on offer may be `v1alpha1`, `v1beta1` or both according to the GKE version, and the `cma-sandboxes` chart finds out by querying the cluster. Those versions are served by the feature that this command turns on, the Agent Sandbox add-on:

```sh
gcloud beta container clusters update CLUSTER --enable-agent-sandbox
```